**My agent sometimes reaches a hard decision halfway through a task. Does it have to end the turn before anything else can weigh in? This is Claude Managed Agents.**

No. Claude Managed Agents can give a session an advisor, which the session can consult in the middle of a turn. Enable it by adding an `advisor` entry to the `multiagent` configuration on the agent:

```
advisor: {type: "enabled", model}
```

Here `model` stands for the advisor's model. The `multiagent` configuration sits on the agent, the persisted and versioned config that sessions reference. If you add the advisor by updating an existing agent, sessions that are already running keep their pinned version. New sessions get the latest version unless they pin another one.